**The code-review skill already lists the inline comment tool in its `allowed-tools` frontmatter. Isn't repeating it in `claude_args` redundant for the Claude Code GitHub Action?**

It looks duplicated, but it does a separate job. The Claude Code GitHub Action starts the MCP server that posts inline comments only when `--allowedTools` inside the `claude_args` input names the tool. The skill's own `allowed-tools` frontmatter naming the same tool does not cause that server to start. So in a workflow running `/code-review:code-review`, keep this line:

```yaml
claude_args: '--allowedTools "mcp__github_inline_comment__create_inline_comment"'
```

Together with the `--comment` flag in the prompt, this line determines where the review goes.